Devon coordinates a youth mentoring program and already uses Claude now and then. His results are uneven: some drafts are useful and others miss the mark. He has been keeping a document of prompts that happened to work, but he would rather learn a method than collect lucky examples.

"AI Fluency for nonprofits" on Claude Academy fits this goal. It builds practical AI collaboration skills for nonprofit work, and it does so with a structure called the 4D Framework. The four Ds are Delegation, Description, Discernment and Diligence. Because the material is aimed at nonprofit work specifically, Devon learns the framework in the setting where he will apply it. To begin, he opens the Claude for nonprofits collection on Claude Academy and picks "AI Fluency for nonprofits" from the items under "Start here".